The `/summarize` slash command, part of the research-agent demo in Anthropic's GitHub repository anthropics/claude-agent-sdk-demos, ends its list of summary requirements with a Source Quality Assessment. In it Claude names the most reliable sources found during the research, notes any questionable sources, and states an overall confidence level.